**Q: What does the `CommandHandler` class in the Zoom plugin's Linux example give me, and which methods care about threads?**

`CommandHandler` is a C++ wrapper around the Zoom Video SDK command channel, shown in the partner-built Zoom plugin in Anthropic's knowledge-work-plugins repository. Its public methods fall into four groups:

- **Sending:** `SendToAll` and `SendToUser` must be called from the GLib main thread. `SendToAllFromBackground` is the thread-safe option.
- **Status:** `IsConnected` reports whether the channel connected.
- **Delegate hooks:** `OnCommandReceived` and `OnConnectResult` are called from your SDK delegate.
- **Message handling:** `SetMessageHandler` registers your own callback for incoming commands.

```cpp
using MessageCallback = std::function<void(IZoomVideoSDKUser*, const std::string&)>;
void SetMessageHandler(MessageCallback callback) { m_callback = callback; }
```

The callback receives the sending user and the command text. There is no background variant of `SendToUser` in the class.